When a person takes more than 5 minutes to answer before each turn, refreshing the 5-minute Claude prompt cache with extra keep-alive calls stops paying off on Claude Sonnet 5.5 and Claude Opus 5.5. The penalty against the longer cache was above 50% at 45-minute pauses and a few percent at 6-minute pauses in Anthropic's measurements. As long as few of those waits go beyond an hour, choose the 1-hour cache duration for these models.